Years ago, the administrators at a bicycle-sharing company limited Google Cloud permissions to approved domains. Now a developer there, working on a Claude-based rider help desk, needs to let an outside account use an encryption key, and the grant won't go through.

The setting in the way is domain restricted sharing, the organization policy `constraints/iam.allowedPolicyMemberDomains`. Customer-managed encryption keys (CMEK) with Google Cloud KMS depend on granting Anthropic's service account access to a key that the customer owns. When the Google Cloud organization enforces this constraint, it blocks that grant.

There are two ways through. The administrators can add a project-level exception, or they can allow Anthropic's Cloud Identity customer ID. The ID is obtained by contacting Anthropic. Once either change is in place, the developer can grant the roles on the key to `anthropic-cmek-client-us@gcp-anthropic-cmek-clients.iam.gserviceaccount.com`.